**Q: I know Rakuten mostly as an online shopping company. What is it doing with Claude?**

E-commerce is only part of it. Rakuten is a global technology company with over 70 businesses, covering e-commerce, travel, fintech, digital content and communications. Its work with Claude belongs to a company-wide strategy that Rakuten calls "AI-nization." Under that strategy, the company first used Claude Code to speed up software development. It then moved on to building AI agents on Claude Managed Agents, Anthropic's suite of composable APIs for building and deploying cloud-hosted agents at scale. Those agents work alongside Rakuten employees in every business function, so the effort reaches well beyond the engineering teams.